**Custom slash commands can be written by Claude**

Claude Code custom slash commands are prompts stored as markdown files in `.claude/commands/`, and users do not have to write those files by hand. Anthropic's CLAUDE.md guide suggests asking Claude instead, with a request such as:

```
Create a custom slash command called /performance-optimization that analyzes code for database query issues, algorithm efficiency, memory management, and caching opportunities.
```

According to the guide, Claude then writes the markdown file to `.claude/commands/performance-optimization.md`, and the command is available immediately.